A finance manager at a staffing firm is asked whether handing first-round candidate checks to software has ever saved real money, and she needs a published figure. Anthropic's case study of Braintrust, an AI-powered recruiting platform that uses Claude, supplies one. It reports that Braintrust's talent screens, its checks of candidates, were 100% AI-powered. Results arrived in minutes rather than weeks, throughput was uncapped, and the savings came to over $150K. That amount is described as saved "to date," so it is a cumulative total as of the case study and not a yearly rate. When she cites it, the accurate framing is that Braintrust achieved these results with Claude and that the dollar figure reflects the time the case study was written.